For portfolio analysis in Claude, financial advisors can add a connector whose tool list includes `analyze_portfolio`, `analyze_risk`, and `analyze_scenarios`. Four more tools share that prefix, namely `analyze_characteristics`, `analyze_esg`, `analyze_fund_health`, and `analyze_opportunities`. Alongside them sit `project_wealth` and `compare_performance`. All nine of these tools belong to the BlackRock Advisor Center connector listed in the Claude marketplace.